**How to find webhook signature guidance in the Zoom plugin for Claude**

The Zoom plugin is a partner-built Claude plugin kept in the `anthropics/knowledge-work-plugins` GitHub repository under `partner-built/zoom-plugin`. Its README describes it as a plugin "for planning, building, and debugging Zoom integrations." A developer looking for its material on checking webhook signatures can follow these steps.

1. Open the webhooks skill's reference folder, `skills/webhooks/references/`, inside the plugin directory.

2. Do not expect the guidance in `signature-verification.md`, despite its name. That file is only a pointer, and its entire text is:

```markdown
# Signature Verification

This content lives in `verification.md` (URL validation + request signature verification).

- See: [verification.md](verification.md)
```

3. Follow the relative link to `verification.md`, which sits in the same folder. According to the pointer, that file holds two topics together: URL validation and request signature verification.

4. To have Claude work with the plugin rather than reading its files by hand, install the directory as a local Claude plugin. The manifest is at `.claude-plugin/plugin.json`, and the bundled Zoom MCP connectors are defined in `.mcp.json`.

5. If the signature question comes from an integration that is already failing, the plugin also offers the `/debug-zoom` slash workflow, implemented as a skill at `skills/debug-zoom/SKILL.md`, for triaging a broken Zoom integration.